Carlos is building an internal form with a dropdown labelled "Who does this cap apply to?" and needs to know what JSON each choice should produce for the Claude API.

In Set Spend Limit (`POST /v1/organizations/spend_limits`, beta), the `scope` body parameter says what the limit applies to, and it has three shapes:

- `{"type": "user", "user_id": ...}` selects a single member of the organization.
- `{"type": "organization"}` needs no ID.
- `{"type": "workspace", "workspace_id": ...}` selects one workspace of a Claude Console organization.

Both `user_id` and `workspace_id` are tagged IDs; a member's looks like `user_01WxYzAbCdEfGhJkMnPqRsTu`. Carlos's form should offer only the choices that suit the organization. Claude Enterprise organizations set `user` limits, Claude Console organizations set `organization` and `workspace` limits (an early access preview, requested through the Anthropic account team), and any other combination returns 400.